# Worked Example: Onboarding a Patent Prosecution and Open Source Practice

Suppose a user of the ip-legal plugin (from Anthropic's claude-for-legal repository) runs `/ip-legal:cold-start-interview`, the skill that writes the plugin's practice profile. Asked which IP subject matters they handle, the user picks patents and open source, with no trademark work and no assertion work.

**Sub-focus.** Claude is told to narrow each pick. The user says the patent work is prosecution only and the open source work is compliance. A prosecution-only patent practice does not need the litigation approval chain, so those questions drop out, just as a brand-protection-only trademark practice would skip prosecution and docketing questions.

**Part 1, practice-area mix.** The two picks are pre-filled rather than asked again, and the volume follow-up covers only patents and open source.

**Part 2, jurisdiction footprint.** Subquestions are limited to practiced areas, so this user is not asked about marks. A trademark-only practice would instead skip the patents question.

**Part 3, practice documents.** Only relevant documents are requested. A patent-and-OSS (open source software) practice is not asked for brand guidelines.

**Part 4, enforcement posture.** OSS compliance plus patent prosecution, with no trademark and no assertion, contains no enforcement work, so this part is skipped entirely. Had the user also picked trademark with enforcement work, the enforcement questions would have been asked for trademark alone.

**Recording the result.** The mix is written to the `## IP practice profile` section of the profile under `Practice area mix:`. The skill's own example shows the intended shape: a practice that picks only "Patents (prosecution)" gets a patent-prosecution profile with explicit "N/A" on the other areas, not a generic profile holding placeholders in every section.